Who manages the Google Cloud offering tells you how far the Anthropic SDK's OpenTelemetry tracing is listed to reach. Messages API requests can be traced with any model on both offerings. Managed Agents requests are a different matter: the Google managed offering has no entry for them. The entry for Managed Agents belongs to Claude Models on Google Cloud (Anthropic managed).